Mei analyzes customer feedback, and last week she had Claude build a quick tool for reading open-ended questionnaire responses. The data in it is already old, yet she keeps missing the way it grouped and narrowed the answers. Is any of it salvageable?

A similar story appears in Kevin Martin's December 16, 2026 article "How the Claude Code team uses Artifacts." A user researcher built an artifact, meaning something Claude makes such as a dashboard or small interactive tool, to explore free-text survey answers. It started as a snapshot. Its topic list and filters proved worth keeping, so the next day they moved into the team's permanent research tool. Martin uses the case to show that parts of a short-lived artifact can be kept for reuse. For Mei, that means picking out the topic groupings and filters she relied on and carrying them into whatever tool her team keeps long term.